Aisha's Model Context Protocol (MCP) server crams a long, multi-line explanation into the text of every failure, and her teammates find the logs unreadable. She wants a short summary with the details kept somewhere else.

The `Error` object in MCP 2026-07-28 separates the two:

```ts
interface Error {
  code: number;
  message: string;
  data?: unknown;
}
```

`code` is required and gives the error type that occurred as a number. `message` is also required, and it is a short description that SHOULD be limited to a concise single sentence. `data` is optional and holds additional information whose value the sender defines, such as detailed error information or nested errors.

Aisha trims `message` to one sentence and moves the long explanation into `data`, in whatever structure her server chooses.